# Annotated script: building the migration block in Python

Moving many Claude Managed Agents (beta) agents from `coordinator` to `multiagent_20261001` is safer when one function assembles the new `multiagent` block. This Python helper produces a block that preserves what each agent could already do and adds nothing.

```python
def migration_block(agent_entries, advisor_model=None):
    block = {
        "type": "multiagent_20261001",
        "workflows": {"type": "disabled"},
    }
    if agent_entries:
        block["subagents"] = {
            "type": "enabled",
            "predefined_agents": agent_entries,
            "inline_agents": {"type": "disabled"},
        }
    else:
        block["subagents"] = {"type": "disabled"}
    if advisor_model:
        block["advisor"] = {"type": "enabled", "model": advisor_model}
    return block

block = migration_block(
    [{"type": "agent", "id": "agent_01HqR2k7vXbZ9mNpL3wYcT"}],
    advisor_model="claude-opus-5-6",
)
```

**`agent_entries` pass through untouched.** Entries keep the form they had under `coordinator`. They must be sent again, since an omitted `subagents.predefined_agents` becomes an empty list in this update.

**The advisor is an explicit argument.** An advisor is a model the primary thread consults for guidance. Left out of the migration update, it defaults to disabled.

**Two settings are switched off by hand.** `workflows` (background programs that run many agents) and `subagents.inline_agents` (subagents the agent defines itself) default to enabled. Drop either line to grant that ability.

**The `else` branch avoids a 400 error.** Disabling `subagents.inline_agents` while listing no agents is rejected. An agent with an advisor and no subagents gets `subagents` disabled as a whole.

Send the returned block as `multiagent` in a single agent update. Then create a fresh session to test it, because sessions that existed before the update are left as they were. Skip agents on Amazon Bedrock, which accepts only `coordinator`.